A bookkeeper has inherited a client's crypto accounts in TRES Finance and cannot tell which method is being used to work out what the assets cost. The client also wonders about switching methods and running the numbers again.

In the TRES Finance Plugin for Claude Code, `tres-cost-basis` is the skill that manages cost basis calculation in TRES Finance. It can check the status of the calculation, view or change the strategy, trigger a recalculation and review financial issues. The strategy is the calculation method, and the named options are FIFO, LIFO, AVG, MAX_GAINS, MAX_LOSSES and FIFO_IMPAIRMENT. He can begin by asking Claude Code to show the status and the current strategy. If the client decides to move from FIFO to AVG, for example, the same skill handles the change and triggers the recalculation.